A developer who wants to run one Claude Agent SDK research agent locally, on Modal or on Kubernetes can keep a single agent, image and HTTP interface for all three targets. That is the design of `claude_agent_sdk/hosting` in Anthropic's claude-cookbooks repository, which takes the agent built in `00_The_one_liner_research_agent.ipynb` and hosts it in three tiers. The first of them runs the shared image locally and is named Tier 1, Local Docker.